A lower price per token is only half of the cost comparison for a team leaving Claude Opus 4.6, because an identical piece of text can use more tokens on the model it is moving to. That model, Claude Opus 5.6, also refuses Messages API requests that carry a thinking budget or a sampling parameter such as `temperature`. Its thinking is always on. The migration involves further changes beyond these.